An asset management firm pays for its Market analysis and Contract review projects from one budget, although different teams run them. Hiring plans comes from another budget. The developer wants both budget and team recorded on each claude.ai project in Claude Enterprise.

Project tags (beta) allow this, because a project can carry several tag keys, each with exactly one value. A tag key is the reporting category, and the value is the code. Market analysis gets `cost_code` `CC-4410` and `team` `research`. Contract review gets `cost_code` `CC-4410` and `team` `legal`. Hiring plans gets `cost_code` `CC-2075` and `team` `people`. A report grouped by `cost_code` shows two totals: `CC-4410` combines the first two projects, and `CC-2075` covers Hiring plans. A single project can't hold both `CC-4410` and `CC-2075` under `cost_code` at the same time.